**Recognizing a response whose `type` is `"bundle_repositories"`**

A Claude API response with `type` set to `"bundle_repositories"` reports the GitHub access that a Claude Tag Bundle gives Claude. Three more fields accompany that fixed value. One is the string `bundle_id`, and the other two are arrays of strings named `repositories` and `read_only_repositories`. This four-field shape comes from the beta endpoint `GET /v1/organizations/claude_tag/bundles/{bundle_id}/repositories` (Get Bundle Repositories), and the object's name is `BetaClaudeTagBundleRepositories`.